**Q: Do I have to hunt through AWS Marketplace for our private offer before signing up for Claude Platform on AWS?**

The sign-up flow finds it for you. When you sign up on the **Claude Platform on AWS** service page in the AWS Console, the AWS Console looks up any private offer associated with your account. It then prompts you to accept the offer in AWS Marketplace.

For the terms of the offer, contact your Anthropic account representative.

Timing matters here. Discounts cannot be applied retroactively to usage incurred before your private offer is accepted, so any requests you send ahead of acceptance won't receive the discount later. Complete the acceptance step in AWS Marketplace before you start running workloads that you expect to be discounted.